**How to enable Teams search and channel reading in the local Microsoft 365 connector**

These steps apply to the local Microsoft 365 connector for Claude Desktop, whose permissions are set by the `scope` field of its `managedMcpServers` entry. The admin console and the in-app configuration window call that field **Access**.

1. Pick the scopes. `ChannelMessage.Read.All` lets Claude search Teams messages, 1:1 and group chats included, and list the messages of a channel. `Team.ReadBasic.All` and `Channel.ReadBasic.All` let it list the user's teams and channels, which is how it finds the IDs that the channel-message tools take.
2. Get admin consent first. `ChannelMessage.Read.All` requires tenant-admin consent, granted in Microsoft Entra before the scope is listed. If the connector asks for it without consent, Entra does not drop that one scope. It refuses the entire token request with `AADSTS65001`.
3. Write out the full list. The connector requests exactly what `scope` contains, plus `User.Read` and `offline_access`, so repeat the standard scopes you want to keep, such as `Chat.Read` and `Mail.Read`, beside the new ones.
4. Match the app registration. Everything in `scope` must be consented there too. When **Access** differs from the default scopes, the form displays **Approve in Microsoft Entra**, a link that lets an Entra administrator consent to everything under **Access** in one step. Click **Copy link** to send it to that person. The admin console shows the link, and the in-app configuration window shows it in Claude Desktop 20.10192.0 or later.

Until `ChannelMessage.Read.All` is granted, a Teams message search returns an error containing an admin consent link, even for 1:1 and group chats. With `Chat.Read`, Claude can still list chats through `teams_list_chats` and read their messages through `read_resource`.